# Briefing for Owners: What the lead-finder Skill Will and Will Not Ask or Claim

The lead-finder skill, one of the skills in Anthropic's Small Business plugin, builds lists of prospects to call. Its instructions to Claude may differ from what an owner expects in three places.

**No request to describe an ideal customer.** The skill warns Claude against asking, "Who's your ideal customer?" Its view is that an owner's answer reflects who they wish they sold to, whereas the customer data shows who actually pays, and the difference between them is usually the whole insight. A vague reply, such as anyone who values quality, leaves the search without usable filters.

**No requirement for Apollo.** Apollo is a data provider, and the skill does not treat its absence as a blocker. Most owners in this segment have no provider connected and never will, so stalling would make the skill useless to most of its audience. The model reply it offers is:

```
"Apollo isn't connected, so I'll build this from public sources — permit
filings, the property association roster, and review sites. Expect a shorter
list than a data provider would give, but every row will be one I actually
checked."
```

The skill maintains that lists sourced from the web are often better per row and directs Claude to state this directly, without apology.

**No guessed address shown as fact.** An email address is sometimes pattern-matched from other addresses at the same company. In that case the skill has Claude mark its confidence as inferred and not verified, in a line like this:

```
Confidence: inferred — pattern-matched from two other addresses at this
            company, not verified
```

The outreach step that follows treats inferred addresses differently, and it depends on an honest confidence level to do so.